**Claude Code installer stalls on a company network**

An installation of Claude Code that stalls or fails at the office most likely cannot reach `storage.googleapis.com`, the host it downloads from, because the corporate network blocks it. Where no proxy can be used, the IT team is the group to ask for the offline package. Otherwise, tell the shell about the proxy before launching the installer again, using `export HTTPS_PROXY=http://proxy.example.com:port` with the company's actual proxy host and port.